**Decision guide: choosing a provider for Claude Code Action**

Claude Code Action, from the repository anthropics/claude-code-action, accepts several authentication methods. The choice determines where API calls are sent and which setup path is open.

| Provider | Setup path |
|---|---|
| Anthropic direct API (API key or workload identity federation) | The `/install-github-app` quickstart is available |
| Amazon Bedrock | docs/cloud-providers.md |
| Google Vertex AI | docs/cloud-providers.md |
| Microsoft Foundry | docs/cloud-providers.md |

**If the team uses the Anthropic API directly,** it has two ways to authenticate: an API key or workload identity federation. Direct API users are also the only ones who can use the quickstart, a Claude Code terminal command named `/install-github-app`.

**If the team goes through Bedrock, Vertex AI or Foundry,** the quickstart is not an option. The README sends these users to the file docs/cloud-providers.md, which the documentation list titles Cloud Providers, for setup instructions.

**What stays the same in every case** is where the action executes. It runs entirely on the team's own GitHub runner, a property the README lists as "Runs on Your Infrastructure". The qualification is that Anthropic API calls go to whichever provider was chosen. A repository set up with Google Vertex AI, for instance, runs the action on its own runner and sends the API calls to Vertex AI, while a repository set up with an Anthropic API key also uses its own runner and sends the calls to Anthropic's direct API.